**Q: I'm new here. One model in my Claude Desktop Code tab picker says "Set by admin". Am I locked into it?**

You aren't locked in. **Set by admin** next to a model means your organization's managed settings name it in the `model` key. The label affects which model a session starts on: when a new local session starts, that model comes ahead of whatever you picked last, provided it's a model you can select.

You can still choose a different model for a session from the picker. While the label shows, expect the next new local session to start on the admin's model again instead of your most recent choice.